Nothing is lost when a user keeps chatting while Claude writes a summary. Turns taken after the summarization request went out are not part of the summary; the application lists them, unedited, behind the `compaction` block, and the API hands them to Claude as they are. If the first of them is an assistant reply, it sits directly after the assistant message holding the block, and that back-to-back pair is accepted. This rule of on-demand compaction (Claude API beta, `compact-2026-09-04`) is the foundation for Compaction in the background.